**Slow steps, misread screens and hostile pages**

A web agent built on Claude can take time between actions, misjudge what a screenshot shows, or meet injected instructions in page content, which is untrusted input. These latency, vision accuracy and prompt-injection concerns match the ones known from computer use. For that reason the computer use tool's recommendations on prompting, screenshot history, action delays, action validation and logging also apply when you write the code that executes calls for the browser use tool, `browser_toolset_20260801`.